**Finding out why a connector approval failed**

Several different problems produce HTTP 400 when a script approves a Connector Request (the members' gathered requests for one directory connector) through the Admin API, so the status alone does not tell them apart. The specific cause of a failed `POST /v1/organizations/connector_requests/{directory_connector_id}/approve` call is in the response body, at `error.details.error_code`. Error handling should also allow for the general HTTP errors. This beta Connectors API endpoint serves Claude Enterprise organizations only, which excludes Claude Console organizations, and it is unavailable where HIPAA readiness is enabled.